A screenwriting tool lets writers pick a different Claude model from a dropdown in the middle of a session. Worried about errors and wasted money, its developer wrote a filter that removes the earlier model's reasoning from the saved messages whenever the selection changes to or from Claude Opus 5.6.

The filter isn't needed. A model's reasoning travels in thinking blocks, and the Messages API sorts them out itself during a model switch: it drops any thinking block that the receiving model can't read, and it doesn't bill for a dropped block. The developer should delete the filter and keep sending the conversation's full history. That holds in both directions. Sending everything also preserves reasoning where it is readable, for example when a session moves from Claude Opus 5.5 to Claude Opus 5.6, or returns to Claude Opus 5.6 after time on another model.